A payments startup's internal assistant fetches material from three places before Claude replies: the source code, the quarterly financial reports, and the merchant agreements. One general model indexes everything, and the developer wonders whether each collection has a better-suited option.

Fetching passages for a model to answer from is retrieval-augmented generation (RAG), and the fetching uses text embeddings. Anthropic has no embedding model, but Voyage AI by MongoDB offers specialized ones. `voyage-code-4` is optimized for code retrieval and agentic coding applications. `voyage-finance-2` targets finance retrieval and RAG, and `voyage-law-2` targets legal retrieval and RAG.

The finance and legal models are listed as previous generation, so their lifecycle status is worth checking in the MongoDB documentation. `voyage-law-2` also has a 16,000-token context length, against 32,000 for the other two.

```python
import voyageai

vo = voyageai.Client()
result = vo.embed(["Merchant termination clause"], model="voyage-law-2", input_type="document")
```